In an async tools conversation on the Messages API, one ID can appear on two `tool_result` blocks. A slow call `toolu_01` is first answered with `status: "running"`, and minutes later it is answered again under `toolu_01` with the outcome. The outcome doesn't go under the ID of the `wait` call that Claude made in between: that call, say `toolu_02`, gets a result of its own. The second block for `toolu_01` is called a late result. Async tools are supported by Claude Opus 4.8 and newer models.